**Q: Pro subscriber here. Does Claude Code work with my plan?**

Yes, Pro is one of the plans that you can use with Claude Code, the product that puts Claude in your terminal to write, review, and ship code. Max and Ultra work with it too, so someone on any of those three plans can use Claude Code with their plan. The Claude Help Center covers Pro, Max, and Ultra together in the article "Use Claude Code with your Pro, Max, or Ultra plan." Team and Enterprise plans can also be used with Claude Code, and they have a separate article of their own.